**Picking Claude models by name before running discovery in Claude Desktop on 3P**

Administrators on Claude Desktop 20.12914.0 or later in a third-party (3P) deployment can see Claude models listed by name without first clicking **Test model discovery**. Such a list doesn't suit a gateway that uses model names of its own, where the entries to add are the ones the test finds. It is also absent on Amazon Bedrock Mantle, in AWS GovCloud Regions, and in a single region of Google Cloud's Agent Platform. The names appear in the **Choose a model** menu, under the model list in the in-app configuration window.